# Board questions about where Claude Team and Enterprise data goes

**Where is our data stored?**
Data from Claude Team and Enterprise plans is stored in the United States.

**Is it also processed only in the United States?**
Not by default. Processing may route through data centers in the US, Europe, Asia and Australia. An Enterprise plan on usage-based billing can restrict inference, the step in which the model processes a request, to the US.

**Which other companies handle it?**
Anthropic relies on sub-processors, which are vendors for cloud hosting, support, billing and similar services, and it publishes the list of them.

**How would we learn that a vendor was added?**
Changes are posted to the Anthropic Trust Center, and Anthropic gives advance notice of new sub-processors under its Data Processing Addendum. An organization can subscribe to the Trust Center news feed.

**Does Anthropic itself process our data for anything?**
It may do so for internal processes. Safety-related review, product support and incident response are examples, and the Data Processing Addendum sets out the details.

**What certifications does Anthropic hold?**
It holds three: SOC 2 Type II, ISO 27001:2022 and ISO/IEC 42001:2023, the last of which concerns AI management. The certifications are the same for Team and Enterprise.

**Can board members or legal counsel check the evidence?**
Reports and certificates are available from the Anthropic Trust Center. Some of them are available only on request.

These answers are not legal advice. If one differs from the organization's agreement with Anthropic, which for most Team plans is the Commercial Terms accepted at signup, the agreement governs.